Three months after a game studio subscribed to a Claude Team plan, its finance lead, Henrik, notices that nobody entered the company's tax number at signup. He is considering cancelling and subscribing again just to get back to that form.

Starting over is unnecessary. A Claude Team plan's Tax or VAT ID can be added, or an existing one updated, after signup from Billing Settings. Henrik clicks the "Update" button next to the payment method, enters the ID in the field on the payment update form, and saves the changes. He should expect one limit: the change takes effect for future billing cycles only. The invoices already completed during those first three months stay as they are, since completed invoices cannot be updated retroactively.